**Q: Checking camera and mic permission for my Zoom embed just gives me a true or false, doesn't it?**

No, the state is one of three strings. In the Web SDK Embedding guide of the Zoom plugin for Claude, a partner-built plugin in Anthropic's knowledge-work-plugins repository, the current permission state is read with `navigator.permissions.query`, once per device:

```javascript
async function checkPermissions() {
  const camera = await navigator.permissions.query({ name: 'camera' });
  const microphone = await navigator.permissions.query({ name: 'microphone' });
  
  return {
    camera: camera.state,      // 'granted', 'denied', 'prompt'
    microphone: microphone.state
  };
}
```

Each result has a `state` value of 'granted', 'denied' or 'prompt'. The true/false result belongs to a different function in the guide, the one that requests access with `navigator.mediaDevices.getUserMedia({ video: true, audio: true })` before joining.